**Claude answered my mention in Slack with "Claude is disabled in this channel. Your admin can re-enable it here." Did someone kick it out?**

That reply from Claude Tag, the Claude app you mention in Slack, points to a setting. The channel's **Enable Claude Tag in this channel** switch is off. The off state can come from three places: someone set it on the channel's own page in admin settings, the channel inherits it from its workspace, or the channel inherits it from the **Slack** page, where **Respond in all channels** is off. Some organizations have a **Slack** page with a single **Respond in channels** switch instead of per-channel switches. There, the same reply means that switch is off or the channel's workspace is switched off on its own.